The number 256 matters to an application that sends a large tool set to Claude Sonnet 5.6 or Claude Opus 5.6 through the Claude API. It is the most tools with schema-held inputs that one request to either model may include. Those tools are marked `strict: true`, and the feature behind them is strict tool use, one half of structured outputs.